# Troubleshooting `forceLoginOrgUUID` in Claude Desktop

`forceLoginOrgUUID` is the managed-profile key that limits standard Claude Desktop sign-in to the Claude organizations it lists. These problems can follow its deployment on devices that use the Enterprise Admin Console.

## The console's settings stopped applying

**Cause:** The value names only other organizations' IDs, or Claude Desktop can't read it. In both cases the app runs on the managed profile alone. The same loss of console settings occurs on versions before 2.37337.0, which ignore the admin console when the key is set.

**Check:** Compare the deployed value with **Value** in the **Allow only this organization with device management (MDM)** row, found under **Desktop sign-in** at **Organization settings > Desktop 3P > Connection**. It should be the Claude organization's ID. `deploymentOrganizationUuid` is a different identifier, one that the administrator generates, and it doesn't belong here.

**Fix:** Correct the value, then restart Claude Desktop. Should the console's settings still be missing, ask the user to sign in to the organization again.

## A user sees "This account is not approved by your enterprise admin"

**Cause:** The key is working as intended. The user signed in to standard Claude Desktop with an account that isn't in the organization, and the app lets them do nothing except log out.

## The profile arrived, but the restriction hasn't been confirmed

**Fix:** Restart Claude Desktop. The restart after the profile reaches the device is part of the rollout.

## **Sign in with Claude Console** isn't limited

**Cause:** The managed profile selects the Claude API. In that configuration, `forceLoginOrgUUID` on its own doesn't restrict **Sign in with Claude Console**, which has to be limited to your organizations separately.